`connector_tool` and `connector_scope` are two resource kinds for RBAC Role Permissions in the Claude API, and each has its own `action` vocabulary. A `connector_tool` grant carries a tool-access action, which is either `use` or `always_allow`. A `connector_scope` grant carries the scope action `grant`, meaning the role may receive the named OAuth scope when tokens are minted for the connector. Both kinds are returned by the beta List RBAC Role Permissions endpoint, available to Claude Enterprise organizations only.